The Pooled budget column lets Claude Enterprise admins check pooled group budgets, the shared monthly amounts in beta, at any time. It is on the "By group/tier" tab in Organization settings > Usage. For each group it shows the pooled budget and how much has been used this month. The usage bar turns amber at 75% and red at 90%. A group with no pooled budget shows a dash.